An IT manager at a regional bank wonders why his standard security tools might not be enough, given that they catch common malware without trouble. Anthropic's case study on Stairwell, a cybersecurity company that uses Claude, describes the gap. Organizations now face a new breed of cyber threat: rather than relying on common malware that traditional security tools easily detect, attackers build custom attacks aimed at one particular company. Ben Smith, VP of Engineering at Stairwell, used the manager's own industry as the example: "If you're a bank, it's worth an attacker's time to make special malware just for you." According to the case study, this targeted approach overwhelms traditional security defenses.